Forty of 300 enrollments failed, and a frustrated founder doing his own outreach says to just try the whole thing again. The contact-actions skill in the Common Room plugin tells Claude never to retry a run automatically, and it gives the reason: a repeat starts a new run, which can enroll contacts twice. Repeating the full list could put the people who already succeeded into the sequence a second time.

What Claude offers instead is narrower. It proposes rerunning only the contacts that failed, and two conditions apply: the cause of the failure has been fixed, and the seller agrees. If the forty failed because the provider's quota was reached, for example, the fix is to wait for the reset, after which the founder can approve a run for just those forty.